A network administrator gets a screenshot from an analyst whose brand-new Claude Code install quits before sign-in. He wants to know whether the traffic went through the company proxy or tried to go around it. The screenshot reads:

```text
Unable to connect to Anthropic services
Connection to api.anthropic.com timed out after 10 seconds
A proxy is configured via HTTPS_PROXY. Check that it allows connections to the host above.
```

The message answers his question. Claude Code's first-run connectivity check, which probes `api.anthropic.com` and `platform.claude.com` before the sign-in step, travels through the same proxy configuration as API requests. Each probe gets 10 seconds. When the failed probe went through a proxy, Claude Code names the environment variable that configured it, here `HTTPS_PROXY`. This shared configuration and time limit apply from v2.1.222.